Adding a redirect URI on a new domain to a live Linked billing app (Claude Platform OAuth, beta) takes more than one click in the Claude Console. You enter it on the **Settings** tab and click **Save changes**, which only opens a dialog box. That dialog box may list domains to prove in sequence, each needing its own DNS TXT record, a **Check** that returns **Proven**, then **Next domain** or **Continue**. Name and homepage edits on the **Appearance** tab use the same dialog box. The button that stores the edit and submits it for review is **Save and send**.